# Briefing for network and capacity engineers: Claude Platform on AWS

Infrastructure staff tend to ask four questions about a new external dependency: how traffic reaches it, where the work happens, what can be controlled, and who sets the limits. Claude Platform on AWS is the Anthropic-operated Claude API platform that is accessed and billed through an AWS account.

**Reaching it.** AWS PrivateLink is supported for connecting a VPC to the Claude Platform on AWS endpoint.

**Where the work happens.** Request processing, model inference, and storage of workspace content (prompts, outputs, files, Skills, and batches, for example) take place on AWS infrastructure that Anthropic uses for the service. One date marks an exception: with workspaces created before September 18, 2026, 00:00 UTC, Anthropic might process requests, store data, and run inference outside AWS. An architecture record should therefore note the workspace's creation time. Subservices might change without notice for older and newer workspaces alike.

**What a developer can control.** Setting `inference_geo` on a request pins inference to a specific geography. The parameter is set request by request, in application code that builds the call.

**Who sets the limits.** Anthropic manages rate limits and quotas on Claude Platform on AWS. On Amazon Bedrock, AWS manages them.

**How capacity relates to other platforms.** The capacity pool behind Claude Platform on AWS is separate from the one for the first-party Claude API and from the one for Amazon Bedrock. A team can run a workload on more than one of these platforms and fail over between them.